An error during authentication, when connecting a work or school Microsoft account to Claude, can mean that tenant-wide consent is missing. A Microsoft Entra Global Administrator gives this consent once, and every tenant requires it. On Team and Enterprise plans that isn't enough, since the Claude organization's Owner or Primary Owner must also turn on Microsoft 365 for the organization. Together these steps make up the admin setup that precedes any member's use of the Microsoft 365 connector.